An `admin_request_resolved` activity in the Claude Compliance API feed (`GET /v1/compliance/activities`) describes the answer to a member's request for admin action. Its `admin_request_id` is the tagged ID of the answered request and begins with `adrq_`. Its `decision` is `"approved"`, `"dismissed"` or `"unspecified"`. Its `request_type` is a string giving the kind of request that was answered, for example `"role_upgrade"`. An excerpt of such an activity, with the ID abbreviated:

```json
{
  "type": "admin_request_resolved",
  "admin_request_id": "adrq_...",
  "decision": "approved",
  "request_type": "role_upgrade"
}
```